**Showing a user what Claude says versus what it runs**

*I'm building a chat UI on the Claude API with the code execution tool. I'd like commentary in normal bubbles and sandbox activity in a collapsible panel. How can I tell them apart?*

Branch on the kind of each block. A response that uses the code execution tool is a sequence in which text and tool result blocks are interleaved. The `text` blocks carry Claude's explanation, so they belong in your bubbles. The `server_tool_use` blocks show what Claude is doing, which suits the collapsible panel.

The outcomes of those actions arrive in tool result blocks such as `bash_code_execution_tool_result`. Because the kinds are mixed together, look through all the blocks in the response instead of reading only the first one.